Request timeouts in the Anthropic Rust SDK (beta) default to 10 minutes and are changed with `timeout()`. On the client builder, the value becomes the default for all requests:

```rust
let client = ClientBuilder::from_env()
    .timeout(Duration::from_mins(1))
    .build()?;
```

On an individual call, it applies to that one request:

```rust
let message = client
    .messages()
    .create(params)
    .timeout(Duration::from_secs(20))
    .await?;
```

The first example allows one minute, and the second allows 20 seconds.